The people-report skill, which sits in the human-resources plugin of Anthropic's knowledge-work-plugins repository, lists four engagement metrics: survey scores and their trends, eNPS (Employee Net Promoter Score), participation rates, and the themes found in open-ended feedback. Engagement is one of the skill's four key metric categories, together with retention, diversity and productivity.